**I'm counting file downloads from Claude by tallying `claude_file_exported` events, one per file. The totals look low. Why?**

Two rules of the Compliance API activity feed (`GET /v1/compliance/activities`) explain the gap. First, downloading several files at once produces a single `claude_file_exported` activity, so events and files don't match one to one. Second, a file downloaded by its file ID is recorded as `claude_file_viewed` instead, so those downloads never appear under the export type.

The `claude_file_exported` activity itself covers two cases: a file was exported from Claude to an external storage destination, or a person used a Claude app to download a file from the sandbox of a chat. That chat can be the person's own or one shared with them.